**Is Claude's text editor tool ZDR eligible?**

Yes, with a condition. The text editor tool (`str_replace_based_edit_tool`), the Anthropic-defined Claude API tool for viewing, creating and editing text files, is eligible for zero data retention, abbreviated ZDR. Restrictions apply to Covered Models, so check whether the model you plan to call is one of them before treating the eligibility as unconditional. The tool itself is client-side: Claude sends commands such as `view` or `str_replace`, and your application runs them in your own environment and returns the results to Claude.